**Q: Is there a setting that lets me read what the advisor told my agent in Claude Managed Agents?**

Whether you can read it depends on which advisor model you chose. In Claude Managed Agents (beta header `managed-agents-2026-04-01`), an advisor is a more capable model that the working model consults mid-turn. You declare it in the agent's `multiagent` roster as `{"type": "advisor", "model": ...}`. The readability of a consultation is a property of that advisor model, and it is set by the same Anthropic policy that governs the advisor tool in the Messages API. When the policy allows a model's output to be shown, you receive the advisor's final text. When the policy withholds it, you receive placeholder blocks instead. The policy can change without an API change, so write your code to accept either result.